**Q: We have no proxy. Several variables in the Claude for Government managed settings for Claude Code are empty strings, so I assume I should blank out `HTTPS_PROXY`, `HTTP_PROXY`, and `NO_PROXY` the same way?**

No. When devices connect directly, omit those three variables from the `env` block entirely. An empty value has an effect: it switches off a proxy that a user would otherwise use.

The empty strings you noticed serve another purpose. `ANTHROPIC_CUSTOM_HEADERS`, `CLAUDE_CODE_EXTRA_BODY`, and `CLAUDE_CODE_EXTRA_METADATA` must be empty so that a user's or a repository's settings file can't change them. The proxy variables belong in the block only if your devices use a web proxy that you manage. This applies to the Claude Code command-line tool in Claude for Government, which is in early access.